# Code review: a server's push stream for MCP Events

This review checks a Streamable HTTP server against SEP-3415, the MCP Events extension (created 2026-10-05, Final, and superseded by the current specification wherever they differ). The server implements `events/stream`, the long-lived request that delivers events as notifications. During idle periods it writes this to the SSE stream every 120 seconds:

```
: keepalive
```

**Wrong keepalive form.** An SSE comment cannot carry cursor state, so the extension does not use it. The heartbeat is a notification in a `data:` frame:

```json
{"jsonrpc":"2.0","method":"notifications/events/heartbeat","params":{"cursor":"historyId_99850","_meta":{"io.modelcontextprotocol/subscriptionId":1}}}
```

Here `cursor` is how far the server has checked, which moves the client's stored position forward even when no event matches. Send `null` for event types without replay support.

**Heartbeats are required.** A server MUST send them periodically so that the client can distinguish a quiet upstream from a dead connection. They help the server too. A write to a dead connection fails, which tells the server to release the subscription and any upstream resources behind it.

**Interval too long.** Intermediaries such as the server's load balancer or the client's egress proxy commonly drop idle connections after 60 to 100 seconds. Server and client each SHOULD stay under the timeouts they know about, and 120 seconds exceeds that common range.

**Concurrency cap.** The SDK layer counts these streams against its general limit on concurrent requests. Server SDKs MUST exempt `events/stream`, because a push subscription does not complete until it is cancelled.

**Abort handling.** When the client aborts the HTTP request stream, the server MUST stop delivering events and release the associated resources. The abort is the terminal signal, so no result follows. If stdio support is added, the equivalent trigger is `notifications/cancelled` carrying the request's `requestId`.